**Q: I'm new to the Anthropic Terraform provider and noticed a resource called `anthropic_service_account`. What does it manage?**

It manages a service account, which is a named non-human identity within the caller's Anthropic organization. The resource belongs to the Anthropic Terraform provider, whose only official source address is `anthropics/anthropic`. That provider lets you manage your Anthropic organization and your Claude Managed Agents resources as code, and a service account is one of the things you can declare:

```terraform
resource "anthropic_service_account" "example_service_account" {
  name = "ci-deploy-bot"
}
```

Here `ci-deploy-bot` is a sample name. The provider is in public beta, so breaking changes that require updates to your configuration may arrive as development continues.